# Questions and answers: inspecting stored transcripts in Redis and Postgres

These answers cover `RedisSessionStore` and `PostgresSessionStore`, two reference adapters for the Claude Agent SDK for TypeScript. Both are example code, unpublished on npm and not maintained for production.

**Where is a session's main transcript?** Redis keeps it in the list `{prefix}:{projectKey}:{sessionId}`, where each element is JSON. Postgres keeps it as rows of `claude_session_entries`, one per entry, with `subpath` set to NULL.

**Where do subagent entries go in Redis?** They have their own list, `{prefix}:{projectKey}:{sessionId}:{subpath}`. To see which subpaths a session has, read the set `{prefix}:{projectKey}:{sessionId}:__subkeys`.

**Which Redis key tracks sessions?** The sorted set (zset) `{prefix}:{projectKey}:__sessions` does, mapping every sessionId to its mtime in milliseconds.

**What does the Postgres table look like?**

```sql
CREATE TABLE claude_session_entries (
  id          BIGSERIAL PRIMARY KEY,
  project_key TEXT NOT NULL,
  session_id  TEXT NOT NULL,
  subpath     TEXT,               -- NULL = main transcript
  entry       JSONB NOT NULL,
  created_at  TIMESTAMPTZ NOT NULL DEFAULT NOW()
);
CREATE INDEX claude_session_entries_key_idx
  ON claude_session_entries (project_key, session_id, subpath, id);
```

Entries that share a `(project_key, session_id, subpath)` key are ordered by `id`.

**Why does a Postgres entry not match the original text exactly?** The `jsonb` type reorders object keys when a value is read back. The `SessionStore` contract permits this, because the `load()` method must return entries that are deep-equal to the ones written, and byte equality is not required.

**Can the Postgres adapter keep the exact bytes?** Yes, after a schema change. Switch the `entry` column to `json`, which preserves text as-is, or to `text`.